**Exa connector for Claude: which tools?**

Two. The Exa listing in the Claude marketplace on claude.com shows these names under its Tools heading:

```
web_search_exa
get_code_context_exa
```

The first is `web_search_exa` and the second is `get_code_context_exa`, and both identifiers end in `_exa`. The same listing describes the Exa connector as "Web Search + Code Docs Search" and says Exa MCP offers real-time web searches, extracts content from any URL, and finds code examples and documentation across GitHub repos, docs sites and StackOverflow. Those two entries are the whole tool list on the marketplace page.